**Questions and answers: the memory tool alongside context editing**

*Why pair the two features on the Claude API?* Context editing (beta) can delete old tool results before the prompt reaches Claude, using a strategy called tool result clearing. A workflow that would overflow the context window needs that space back, yet Claude may still depend on something an old result contained. The memory tool gives Claude files where it can record such details and read them again once the results are gone. During an edit that spans many files, for instance, it can maintain a summary of finished changes.

*How are they switched on?* Both go in one request. With the Python SDK:

```python
client = anthropic.Anthropic()

response = client.beta.messages.create(
    model="claude-opus-5-6",
    max_tokens=4096,
    messages=[{"role": "user", "content": "Hello"}],
    tools=[{"type": "memory_20250818", "name": "memory"}],
    betas=["context-management-2025-06-27"],
    context_management={"edits": [{"type": "clear_tool_uses_20250919"}]},
)
```

*What prompts Claude to write things down?* There are two signals. The memory tool instructs Claude to save progress while it works, and the API warns Claude to store important information when the context approaches the clearing threshold.

*Does every model receive that warning?* No. The API doesn't send it on Claude Opus 5.6, the model in the code above, or on Claude Sonnet 5.6. On those two models, test whether Claude saves what it needs before clearing happens.

*What if needed information still disappears?* Name the tool that produced it in the `exclude_tools` option of tool result clearing, spelled `excludeTools` in Java and PHP and `ExcludeTools` in C# and Go. The results of a listed tool are never cleared, which also means they go on occupying context.